`read:compliance_user_data` is a Compliance API scope that lets a Compliance Access Key read every chat, file, project and session transcript in each organization the key covers, even content the primary owner has never seen. A key holding `delete:compliance_user_data` can delete chats, files, projects and code artifacts permanently. Handle Compliance Access Keys as you would production database credentials, and do the same for Console Admin API keys: keep them in a secrets manager, and never put them in source control or SIEM forwarder configuration.